**Size warnings in Claude Code's `/status`**

In the terminal, `/status` shows a warning when an instruction file that Claude Code loads at session start is too large. The check covers CLAUDE.md files, rules files, and files brought in through `@path` imports. For a session with a 200K context window, the warning starts at 40,000 characters per file. Files below that size can still trigger a warning when, added together, they pass a combined limit.